**Quick reference: seeing what a Claude Code session is doing**

Claude Code 2.1.221, released August 4, 2026, changed several places where a session shows its state. Each row pairs a need with what that release did.

| You want to | What 2.1.221 did |
|---|---|
| Know what kind of session this is | Made `/status` show `interactive`, or a background job that is `attached` or `unattended` |
| Read a VS Code chat without every tool call | Added Focus view, which folds tool activity into an expandable per-turn summary |
| See how tokens divide up | Made the Stats panel include cache tokens and break totals down by input, output, cache read and cache write |
| Learn why fast mode stopped | Reported on the stream when usage credits ran out mid-session, replacing a silent failure |
| Avoid leftover browser tabs | Made Claude in Chrome close the tabs it opened once it no longer needed them |

Focus view belongs to the VS Code extension. It is a chat-menu toggle that also responds to `Ctrl+Alt+F` and to the command "Claude Code: Toggle Focus view". Hiding the activity does not hide progress, because a live indicator shows the tool that is running.

The Claude in Chrome change concerned the tabs that Claude opened itself.